How can a self-hosted Claude Managed Agents deployment reach its restored data without anyone editing a connection setting? The restored copy inherits the name that those settings already point to. To free up that name, the database in use today is renamed with an `_upgraded` suffix, so `<database>` becomes `<database>_upgraded`. Nothing is deleted at this point, and that database stays on disk. The copy loaded from the backup, `<database>_restored`, then becomes `<database>`. This pair of renames is the database swap.